**I'm building a research agent with tools, a big pile of retrieved documents and long chats. Is splitting the prompt into several cached pieces worth it?**

Your design matches the cases where multiple breakpoints in Claude API prompt caching work well. A breakpoint is a `cache_control` marker on a block, and one request can use all four: on the last tool definition, on the static instructions, on the RAG (retrieval-augmented generation) context, and on the final conversation message.

The pattern suits RAG applications with large document contexts, agent systems with multiple tools, long-running conversations that have to keep their context, and applications that optimize parts of the prompt independently. A change invalidates its own segment and everything later, so refreshing your documents leaves the tools and instructions segments reusable.